**Porting our EFS code from `InvokeModel` to `Converse` on Bedrock. Does the user profile ID stay where it was?**

It moves. In Enterprise Frontier Safeguards (EFS) on Amazon Bedrock, `user_profile_id` identifies the end customer to Anthropic. The Messages API and `InvokeModel` both take it in the request body, but `Converse` takes it inside `additionalModelRequestFields`. The streaming version of each API uses the same placement as the regular one.

The project ID moves in this port too: `InvokeModel` uses the `X-Amzn-Bedrock-ProjectIdentifier` header, while `Converse` uses `projectIdentifier` in the body. The profile you send must be the one linked to that project. A missing or different profile makes the request fail with a 400 error.